**How many raw frames per second to expect from a Zoom meeting**

About 30 frames per second is the typical delivery rate for raw Zoom meeting video at 1080p, and the same approximate rate applies at 720p. Below those resolutions the usual range is about 15–30 frames each second. An app that captures raw video has to keep pace with that flow. The numbers come from the Windows Meeting SDK raw video capture example in the partner-built Zoom plugin, found in Anthropic's knowledge-work-plugins repository on GitHub.